Right after a first apply, before anyone has tested the connection, a developer at a bicycle-rental company spots that he pasted the wrong user profile ID for a vendor's Claude-based booking assistant. Rerunning with the corrected ID stops with nothing changed.

The Terraform setup file for an Enterprise Frontier Safeguards (EFS) customer-held Amazon S3 bucket on Claude Platform stores the first apply's external ID, built from `organization_id` and any `user_profile_id`, in `terraform_data.first_external_id`. Different ids would rename the roles and cut off Anthropic's access, so the apply refuses. A deliberate change passes the new values and replaces that resource:

```bash
AWS_REGION=us-east-1 terraform apply -var "bucket_name=<bucket name>" \
  -var "organization_id=<organization id>" -var "region=us-east-1" \
  -var "user_profile_id=<user profile ID>" \
  "-replace=terraform_data.first_external_id"
```

Both region values must match the earlier apply. Forcing this replaces the roles: once "Test setup" has passed, Anthropic can then no longer reach the bucket.